The partial **Token** value on a Claude Enterprise MCP tunnel's page is how an Owner picks out a leaked token. The Owner looks under **Setup tokens** or **Connect tokens**, depending on which kind leaked, finds the entry whose partial value matches, opens its three-dot menu and selects **Revoke**. A revoke that fails twice moves the incident to the procedure for a compromised MCP tunnel. Revoking a connect token disconnects each cluster or host using it until it gets a new one.